**Four IDs and where each one goes**

An ops engineer hands the developer of a school-bus delay notifier four identifiers and says that the EKS pod can now reach the Claude API. The developer has to place them in Python code.

They belong in `WorkloadIdentityCredentials`, the Anthropic Python SDK's credentials for Workload Identity Federation (WIF), which exchanges the pod's projected token for an Anthropic token. Alongside `identity_token_provider`, it takes `federation_rule_id`, `organization_id`, `service_account_id` and `workspace_id`:

```python
import os

import anthropic
from anthropic import IdentityTokenFile, WorkloadIdentityCredentials

client = anthropic.Anthropic(
    credentials=WorkloadIdentityCredentials(
        identity_token_provider=IdentityTokenFile(
            os.environ["ANTHROPIC_IDENTITY_TOKEN_FILE"]
        ),
        federation_rule_id=os.environ["ANTHROPIC_FEDERATION_RULE_ID"],
        organization_id=os.environ["ANTHROPIC_ORGANIZATION_ID"],
        service_account_id=os.environ["ANTHROPIC_SERVICE_ACCOUNT_ID"],
        workspace_id=os.environ.get("ANTHROPIC_WORKSPACE_ID"),
    ),
)

message = client.messages.create(
    model="claude-opus-5-6",
    max_tokens=1024,
    messages=[{"role": "user", "content": "Draft a delay notice for route 12"}],
)
```

The rule, organization and service account IDs are read with `os.environ[...]`. The workspace ID is read with `os.environ.get(...)`, and `ANTHROPIC_WORKSPACE_ID` is required when the federation rule covers multiple workspaces. Message calls need no further changes.